An API key that lives outside the Default workspace changes how a Claude Managed Agents trace link is written. The link has a workspace segment and a session segment. The workspace segment reads `default` when the key belongs to the Default workspace and must hold the workspace ID otherwise. The session segment is filled by `session.id`, available in Ruby once `client.beta.sessions.create` has returned. A variable keeps the swap in one place.

```ruby
workspace = "default" # use your workspace ID if the key is not in the Default workspace
puts "https://platform.claude.com/workspaces/#{workspace}/agents/sessions/#{session.id}"
```